Which issuer does the rule actually trust? A developer running an observatory's night-log summarizer in Kubernetes has to answer that after the Claude Console's **Authentication events** tab reports `jwt_kid_not_in_jwks`.

The summarizer uses Workload Identity Federation to exchange a JWT-SVID, the short-lived token from Idira Secure Workload Access (SWA), for an Anthropic access token. One cause of this failure is a federation rule whose issuer holds the Kubernetes cluster's issuer URL where the SWA issuer URL belongs.

To get the SWA value, request the trust domain from the Idira Secrets Manager API, find `jwt.discovery_endpoints.oidc_discovery_url` in the response, and strip `/.well-known/openid-configuration` from the end. Compare the result with the URL on the rule's issuer. If the issuer already has the right URL, key rotation and caching are what to investigate next.